Two engineers on a changelog-writing tool disagree about skipping eval runs while cutting Claude API costs. One trusts every skipped run equally. The other suspects that some skips are safer than others, and she is right.

In the model × effort cost walk, each cell is a model tier at an effort level, and two pruning rules apply. A pass at tier k and effort e drops the higher-effort cells of that tier on cost alone: they all cost more than the pass, so none can beat it, whether or not it clears the quality floor. This holds even when quality doesn't rise steadily with effort. A fail at tier k and effort e presumes that every lower tier also fails at effort e. That second rule rests on an assumption, tier monotonicity, so it is a presumption about quality and not a matter of cost arithmetic.